**How to Start a Claude Cowork Task from a Rough Idea with Claude Fable 5**

Anthropic's July 16, 2026 guidance says a task in Claude Cowork, its agentic AI system for knowledge work, can begin with as little as an idea. These steps draw on that guidance.

**Step 1: Supply context.** Context is the information Claude works from. In Claude Cowork it consists of your prompt, the files and folders you have shared, and the tools you have connected, such as Asana, Hubspot, Jira or Slack.

**Step 2: Brainstorm inside Claude Cowork.** Claude Fable 5 can read your shared files and use your connected tools while you talk, so it thinks with your real material. According to Anthropic, it notices gaps in an idea while the idea is still easy to change and shows directions you had not considered.

**Step 3: Sharpen the idea with a prompt.** Anthropic offers two. One asks Claude to interview you:

> "Before you start, ask me everything you need to know to get this right."

The other asks for directions:

> "Here is roughly what I want. Give me three ways you could take it, with a quick sample of each."

**Step 4: Begin the task in the same conversation.** Claude Fable 5 then already carries the goal you settled on, the constraints you named and the decisions you made while brainstorming.

**Step 5: Let it work.** Anthropic likens Claude Fable 5 to a highly capable colleague. You explain the situation, agree on what a strong final result looks like, and hand over the job. Less of your time goes to checking each step, which leaves more for deciding what the work should be.